**Q: A teammate said Anthropic's cookbook has something about refusals for Claude Fable 5, but she couldn't remember the name. What is it called, and what would I learn from it?**

She is thinking of "Classifier fallback and billing for Claude Fable 5," a guide in the Claude cookbook at https://platform.claude.com/cookbook/fable-5-fallback-billing-guide. It teaches two connected steps. The first is detecting that a request was refused. The second is falling back, which means passing that request to another model. The guide treats fallback on the server as well as fallback in the SDK. Check the model name before you rely on it: the guide is written for Claude Fable 5.